**`BetaSkill` fields and `BetaSkillVersion` (Anthropic TypeScript SDK, beta)**

`BetaSkill`, the Skill object of `client.beta.skills` in the Anthropic TypeScript SDK, arrived with renamed fields in version 0.122.0 (2026-08-27). `display_name` replaced `display_title`, both on the object and in `SkillCreateParams`, and `latest_version_id` replaced `latest_version`. Skill versions became `BetaSkillVersion` and `BetaDeletedSkillVersion`, in place of the `Version*Response` types. A `BetaSkillVersion` was addressed from then on by its `id`, which starts with `skver_`, and the Unix-timestamp `version` field was removed.